A streamed Claude API response may open directly with answer text even though the request set the thinking type to `"adaptive"` and `display` to `"summarized"`. This is expected: Claude Opus 5.6, for example, can skip thinking, and in that case no reasoning summary comes ahead of the text. A handler should branch on the type of each event it receives and treat the thinking block as optional.